**Q: Claude web search billing: per result or per query? And do failures cost me?**

Billing is per search. One web search is one use, whether it brings back a single result or many.

Searches that fail with an error are not billed. In the Messages API, such a failure still comes with a 200 response, and the error appears inside the `web_search_tool_result` block:

```json
{
  "type": "web_search_tool_result",
  "tool_use_id": "srvtoolu_a93jad",
  "content": {
    "type": "web_search_tool_result_error",
    "error_code": "max_uses_exceeded"
  }
}
```

A search that ends this way carries no search charge. A search that succeeds but matches nothing is a different case: it returns an empty `content` list and is not an error.